A security research lead reports each week on how often her engineers get declined in Claude Code. The telemetry count runs well above what the engineers say they experienced, and one turn shows up twice.

The `server_fallback_hop` attribute on the OpenTelemetry event `claude_code.api_refusal` explains both oddities. Claude Code logs that event when a request returns `stop_reason: "refusal"`. The attribute is `true` when the API's server-side model fallback already retried the refusal on a different model, which means the user never saw that particular refusal. It is `false` when the request ended in a refusal. If the fallback model also refuses, a single turn can emit a `true` hop event and then a later `false` final event, which accounts for the duplicate.

For requests that ended in a refusal, she counts only events where `server_fallback_hop` is `false`, and reports the `true` ones separately.